Wanting the classic Zoom Web Client look is one reason to pick a particular path in the Zoom Meeting SDK on the web. That path comes with two things a developer has to accept: its APIs are callback-style, and it allows less customization of the user interface. According to the Client View (Basic) example in the Zoom plugin for Claude (in the anthropics/knowledge-work-plugins repository), a developer who wants that look and is OK with both of those should use Client View.